A refusal in an excluded category ends a Claude API retry chain at once, whether it came from the requested model or a fallback model. You receive that refusal, and remaining models go untried. A 400 error can point to an unrecognized key on one of the listed models, since only `model`, `speed`, `output_config`, `thinking` and `max_tokens` are allowed there:

```json
{"model": "<permitted fallback model>", "speed": null}
```

Both rules govern entries of a `fallbacks` list in the server-side fallback beta (`server-side-fallback-2026-07-01`).